**Q: DMs are enabled, yet Claude Tag ignores one of my Slack group DMs. Why?**

Some group DMs are excluded even when `Allow direct messages` is on. Claude Tag doesn't answer a group DM in these cases:

- It includes someone from another company through Slack Connect, Slack's way of sharing conversations between companies.
- It is in a workspace still set to Legacy.
- On Enterprise Grid, its members share no workspace.

Guests are a separate case. Outside Enterprise Grid, a group DM with a Slack guest in it follows Claude Tag's guest setting. Under the default value, `Restrict`, Claude Tag posts its guest notice instead of answering. If you saw that notice, look for a guest among the participants.